**Four assumptions that stretch a Claude API eligibility rating too far**

Anthropic rates Claude API features for zero data retention (ZDR), in its Legacy and Enterprise Frontier Safeguards (EFS, in beta) forms, and for HIPAA readiness. Each assumption below applies a rating somewhere it doesn't hold.

**"A feature's rating follows it into Claude Managed Agents."** The platform features table includes features related to both the Messages API and Managed Agents, and some exist in just one of them. What it reports is eligibility in the Messages API. The computer use tool's "Yes" in both columns, for instance, describes `/v1/messages`.

**"Self-hosting makes Managed Agents eligible for everything."** The exception is narrow. Self-hosted Managed Agents is the only Managed Agents case eligible for Legacy ZDR, and no Managed Agents feature is eligible for HIPAA readiness.

**"Under EFS ZDR, nothing is written anywhere."** The phrase "not stored" refers to Anthropic. Sealed Safety Data is sent to storage that belongs to the customer. The EFS ZDR ratings also have a scope in place and time: they cover `api.anthropic.com` and no other host, and they begin to apply when the organization's setup takes effect. Protected health information (PHI) must not be sent to a workspace that uses EFS.

**"The request went through, so our BAA covers it."** A Business Associate Agreement (BAA) and a ZDR arrangement answer different questions, and a ZDR arrangement lets uncovered features run. The eligibility tables alone don't establish coverage. The HIPAA Implementation Guide at trust.anthropic.com/resources is the check to make before PHI passes through a feature.